**Overridden session: does the `agent` in the create response show my changes or the original?**

Both, in different fields. When you create a Claude Managed Agents session with `agent_with_overrides` (the form that replaces fields such as `model`, `system` or `tools` for one session), the `agent` object in the response reflects the configuration after the overrides. If you replaced the model with `claude-opus-5-6`, that is the model the response shows.

The `id` and `version` fields in that same object still identify the base agent, meaning the stored agent and version that the session was built from. You can therefore read what the session runs with and also trace it back to its base, all from one object.